# Support queue: three replies to customers creating keys for EFS

A software vendor on Claude Platform uses Enterprise Frontier Safeguards (EFS, in beta) and has sent key setup instructions to several customers. Each customer follows Anthropic's customer-managed key (CMEK) guide for its cloud. The example user profile ID below is `uprof_011CZkZCu8hGbp5mYRQgUmz9`.

**Ticket 1: "We have our own Anthropic organization. Do we enter that ID?"**

No. Wherever the guide asks for an Anthropic organization ID, enter the one in the instructions we sent, which is ours. That holds even though your company has an organization of its own. If a step says to contact Anthropic, write to us instead.

**Ticket 2: "We're on Google Cloud KMS. What's different from the guide?"**

When you reach the step that adds the organization label, add one more label named `anthropic-efs-user-profile`. Its value is your user profile ID in lowercase, so `uprof_011czkzcu8hgbp5myrqgumz9`. Reply with the key's full resource name.

**Ticket 3: "Azure Key Vault here. Should we lowercase the ID too?"**

Leave the capitals as they are. At the step that adds the organization tag, also add the tag `anthropic-efs-user-profile` with the value `uprof_011CZkZCu8hGbp5mYRQgUmz9`. We need three things from you afterward: the vault URI, the key name and the tenant ID.

**Internal note for agents closing these tickets**

A reply containing key details is not ready for registration yet. Anthropic does not check who owns a key, and the owner controls the encryption of that customer's data. Before anything else, confirm that the Google Cloud project, Azure tenant or AWS account named in the values belongs to the customer. Rely on our own records or a contact we already trust.